The Ralph Loop plugin for Claude Code includes, in its help command, an example titled "Interactive Bug Fix":

```
/ralph-loop "Fix the token refresh logic in auth.ts. Output <promise>FIXED</promise> when all tests pass." --completion-promise "FIXED" --max-iterations 10
```

The prompt itself states the promise, the tagged phrase that signals completion, and both options are set: `--completion-promise "FIXED"` and `--max-iterations 10`. In this example the loop attempts fixes, runs tests, sees failures and iterates on the solution, all in the current session.